**Q: I've done store SEO for years and always treated alt text as a slot for keywords like "buy online." Does Anthropic's seo-ai-visibility skill fill it that way?**

A: It takes the opposite approach. The skill's catalog refresh, in the Small Business plugin, treats image alt text as an accessibility requirement first and a search benefit second. Claude is told to describe the image for someone who cannot see it, which leaves no room for sales keywords. The skill contrasts the two styles:

```
Bad:   MERV 13 filter buy online best price
Good:  White pleated furnace filter, front view, showing the 20x25x1 size
       printed on the cardboard frame
```

The good version gives the color, the angle and the visible detail in the photo.